**Q: I'd like to pilot Claude Commerce Agents without building everything. I believe the merchant agent can run with no ability to write. Is that so?**

It is, and the commerce-agents README advises starting small in just this way. A merchant pilot implements the eight read methods of the backend and has the writes refuse. Digests and metrics then run with no write path.

The shopping side has its own minimal version. A shopping pilot implements search and product details and stubs the rest. A stubbed method returns an unavailable result and changes no prompt bytes. The interfaces in question are `MerchantBackend` for the merchant agent and `StorefrontBackend` for the shopping agent.